**Adapting a sample that sends the same image twice**

Anthropic's Python vision sample for the Messages API calls `messages.create` two times with the same picture and the same question. The repetition exists to illustrate two ways of supplying an image: the first call encodes it inline, and the second passes its web address. A developer who copies the sample into an application should keep one call and delete the other. The choice is between two source types, `base64` for the inline version and `url` for the linked version.